A product manager at a logistics startup has room for one search-quality figure on the weekly dashboard. Her team's internal assistant, built on Claude, can fail in two ways that she cares about equally: pulling in unrelated shipping notes, or leaving out the note that matters.

The F1 score fits that slot. In the Claude Cookbook's retrieval augmented generation (RAG) guide, F1 balances precision (the proportion of retrieved chunks that are relevant) and recall (the proportion of correct chunks that were retrieved). It is particularly useful when a single metric is needed to evaluate a retrieval system, especially with uneven class distributions. It also suits cases where both false positives (irrelevant chunks fetched) and false negatives (relevant chunks missed) matter.

Her engineers calculate it as 2 × (Precision × Recall) / (Precision + Recall). The result runs from 0 to 1, and a higher value generally means better overall performance.